Error handling for customer-billed Claude API traffic needs a value to branch on, because a brand-new connection, an unbillable organization and an exhausted spend limit call for different responses. In Linked billing, a Claude Platform OAuth beta, those cases are associated with `user_profile_billing_not_authorized`, `user_profile_not_billable` and `linked_organization_spend_limit_reached` respectively, among other possible codes. For a request that `/v1/messages` refuses, read the code from `error.details.error_code` in the response.